# Briefing: Steps 2 and 3 of the earnings-analysis Workflow

**Subject.** Anthropic's financial-services GitHub repository includes the earnings-reviewer plugin, whose earnings-analysis skill lays out a step-by-step workflow for earnings updates. Steps 2 and 3 take Claude from a confirmed quarter to a summary table.

**Step 2, Gather Earnings Materials.** Claude is directed to search for and access the real documents for the latest quarter and not to rely on training data. The materials are labeled primary (required), supplemental (if available) and reference (for comparison).

**The gate between the steps.** A mandatory date verification comes before Step 3. Today's date has to be written down, and the earnings release must fall within 3 months of it. The earnings call transcript must be dated within ±1 day of the release. The 10-Q or 10-K, the company's quarterly or annual SEC filing, must be for the same quarter as the release. Every document has to show one quarter, for example all saying "Q3 2024," with no mixing.

**Step 3, Extract Key Metrics.** The template sets six lines against four columns: reported figures, our estimate (headed "Our Est"), consensus, and Beat/(Miss). The lines are revenue, gross margin, EBITDA, operating profit, adjusted earnings per share (EPS) and GAAP EPS. A second block lists key business metrics with their year-over-year change.

**Units for the beat or miss.** Three lines, revenue, EBITDA and operating profit, use dollars plus a percentage, written `$XX (X%)`. Gross margin uses basis points, written `XXbps`. Both EPS lines use dollars per share, written `$X.XX`.